Who can give Claude a GitHub repository in Claude Tag depends on the scope. For their own channel, a channel manager can add one, provided their GitHub account is an admin of that repository. Otherwise the person needs to be an **Owner** in the Claude organization or hold the **Claude Tag Admin** permission. These grants are made in Claude Tag admin settings rather than on GitHub.